**Live challenges, evaluation and adaptive difficulty in debate practice**

During a session in a debate simulator that Claude has created, the challenges are written on the spot, each answer is assessed, and the level of difficulty shifts according to how well the person is doing. These behaviors depend on the user allowing the tool to use Claude when first asked. The mechanism behind all three is Claude's API, which the debate practice artifact uses as the person practices.